Someone who wants to reach Claude straight from an Android home screen, whether to open a fresh chat, take a photo, or speak a message, can do each of these in one tap. The feature that provides this is the Claude Android widget. It requires Android 8.0 Oreo or a later version, and whatever is begun from it draws on the person's usage limit.